**One thread for both manual turns and the tool runner**

Some agents send a few turns by hand through a message thread helper and then let the Claude SDK's tool runner take over. Both the runner and message threads are in beta. To have the runner operate on that helper's thread, obtain it from the helper itself. In Go, that looks like this:

```go
runner := thread.NewToolRunner(tools)
```

C# uses `thread.ToolRunner(tools)`, TypeScript and Java use `thread.toolRunner()`, PHP uses `$thread->toolRunner()`, Ruby uses `thread.tool_runner`, and Python uses `thread.tool_runner()`.